Kwame set up Claude Code to run unattended and started it in plan mode, where it reads and plans, expecting it to move on to the work by itself. He returned to find the session still planning. It also hadn't put any clarifying questions to him.

The cause is `permissions.denyInsteadOfPrompting`, the setting (Claude Code v2.1.319 or later) that denies tool calls which would otherwise wait on a prompt. It also stops other requests for an answer. With it on, Claude Code leaves out the `AskUserQuestion`, `EnterPlanMode`, and `ExitPlanMode` tools, so a session in plan mode can't leave it on its own.

For unattended work that includes edits, Kwame starts in another mode:

```bash
claude --permission-mode acceptEdits
```

Agent teams are an exception: a teammate in an agent team keeps `EnterPlanMode` and `ExitPlanMode`.